New Zoom whiteboards can be made from Claude through five separate tools. `create_a_whiteboard` is the plain version, and `create_a_whiteboard_by_script` builds a board by script. The remaining three target specific uses: `create_a_whiteboard_for_brainstorming`, `create_a_whiteboard_for_meeting_summary` and `create_a_whiteboard_for_strategy_analysis`. Together these five make up the creation tools among the 16 that the Claude marketplace plugin Zoom Whiteboard for Claude provides for working with Zoom whiteboards.